Deeper programmatic access to usage data is what Anthropic says it is building toward with future evolutions of the Claude Compliance API. That roadmap preview is one of three subjects in a single Anthropic session; the other two are the API's essentials (what it exposes and how Primary Owners enable it) and how Claude fits into an existing security stack. All three are covered in the webinar "Securing & Governing Claude: The Compliance API and Security Integrations".